Kwame is piloting Claude Desktop on 3P for his fintech startup, connected to Claude Platform on AWS. He already has a key from the Claude Console left over from a prototype, and he intends to paste it into the configuration.

That key will not work, because Claude Console keys are not accepted here. The managed-configuration key `inferenceAnthropicAwsApiKey`, called "AWS API key" in the app, takes a key generated in the AWS Console under Claude Platform on AWS. It is a string and has been available since version 19.9903.0.

Kwame opens the AWS Console, goes to Claude Platform on AWS, generates a key there and uses it as the value. The setting is not available in the Admin Console, so he sets it another way: in an MDM profile, in the local configuration file, or returned from a bootstrap server.